**Key names that still say Bedrock**

Omar is moving his media company's Claude Desktop on 3P deployment from Amazon Bedrock to Claude Platform on AWS. His configuration still contains keys such as `inferenceBedrockProfile` and `inferenceBedrockSsoRoleName`, and he suspects that they're leftovers to rename.

Those names are correct. Some keys contain `Bedrock` because the Amazon Bedrock provider uses the same keys. Two other things do need his attention. He replaces each Bedrock model ID in the configuration with a Claude API model ID, such as `claude-sonnet-5-5`. He also gives the role that he reuses this provider's policy, with his own workspace ARN:

```json
{
  "Version": "2012-10-17",
  "Statement": [
    {
      "Effect": "Allow",
      "Action": [
        "aws-external-anthropic:CreateInference",
        "aws-external-anthropic:CountTokens"
      ],
      "Resource": "arn:aws:aws-external-anthropic:us-west-2:123456789012:workspace/wrkspc_01AbCdEf23GhIj"
    },
    {
      "Effect": "Allow",
      "Action": "sts:TagGetWebIdentityToken",
      "Resource": "*"
    },
    {
      "Effect": "Allow",
      "Action": "sts:GetWebIdentityToken",
      "Resource": "*",
      "Condition": {
        "ForAnyValue:StringEquals": {
          "sts:IdentityTokenAudience": [
            "https://api.anthropic.com",
            "https://platform.claude.com"
          ]
        },
        "StringEquals": {
          "aws:CalledViaLast": "aws-external-anthropic.amazonaws.com"
        }
      }
    }
  ]
}
```

After the move, users' conversations are sent to Anthropic, which operates Claude Platform on AWS. Devices need Claude Desktop 19.9903.0 or later.